**Unknown values on a pet adoption form**

Shelter volunteers describe animals in a few sentences, and Claude Sonnet 5.6 fills in a listing. Breed is often unknown, and so is size, which otherwise has three fixed choices. The developer marked both fields `nullable`, as in the shelter's OpenAPI file, and got a 400.

On Claude Opus 5.6 and Claude Sonnet 5.6, structured outputs (responses or tool inputs held to a JSON schema) reject `nullable` because it isn't a JSON Schema keyword. A plain field uses `"type": ["string", "null"]` instead. A field with `enum`, `const` or `allOf` uses `anyOf` with `{"type": "null"}`.

```json
{
  "type": "object",
  "properties": {
    "breed": {"type": ["string", "null"]},
    "size": {
      "anyOf": [
        {"type": "string", "enum": ["small", "medium", "large"]},
        {"type": "null"}
      ]
    }
  },
  "additionalProperties": false
}
```